The context window, in the Claude Agent SDK, is the total amount of information available to Claude during a session. It does not reset between turns within that session. The system prompt, tool definitions, conversation history, tool inputs and tool outputs all accumulate in it. Large tool outputs are a significant consumer: reading a big file or running a command with verbose output can use thousands of tokens in a single turn. Long sessions with many tool calls therefore build up far more context than short ones.